**Getting partial benchmark numbers to Claude without editing the opening block**

Partial numbers from a benchmark are ready, the benchmark is still going, and Claude's reply to the call's opening `status: "running"` block was empty and got dropped. The numbers shouldn't be written into that opening block. If they can wait, the application includes them in the final result when the benchmark ends. If Claude needs them earlier, the application repeats the request; once a response arrives, the numbers follow in another `tool_result` for the call. Async tools on the Claude Messages API name that follow-up a late result.